Running spiffe-helper is one way to feed an Idira Secure Workload Access (SWA) identity token to the Anthropic SDK, and it leaves that token, the JWT-SVID, in a file. A team that prefers to hold the JWT-SVID in memory can write a function that fetches it from the SWA Agent and pass that function to the SDK for Workload Identity Federation with the Claude API. Check language support first, because this approach is unavailable in some languages and needs a SPIFFE library from a third party. The function is called a token provider.